An eligible configuration, in a measured latency search on a Claude API workload, passes three tests while carrying its combination, the set of changes switched on with it. First, it clears the quality bar as judged by the decision rule written down after the baseline run. Second, it holds any limit placed on the second wait, the one tracked beside the chosen wait. Third, its cost per task sits within the cost limit. The search's two results are taken only from configurations that pass all three.